A CI job at Mei's startup connects to an MCP (Model Context Protocol) server from its Server Card, the JSON document that describes its URL and headers. The job exits `1`. Mei wants to paste the error into team chat, but the card puts an access token in the URL path.

With `--server-card`, the MCP Inspector CLI validates the card's inputs. A required input that isn't given fails with exit `1`, and the error names every missing input along with the flag that gives it, `--header` or `--card-var`. A value outside the card's `choices` fails the same way, and so does a `--card-var` that the remote doesn't declare.

A value that the card declares secret is masked as `********` in these errors and in the error envelope of any later failure, even when it sits in the URL path. Mei's token is masked if the card declares it secret.